**I've made my prompt byte-stable and cache diagnostics agrees nothing changed, but Claude's prompt caching still isn't kicking in. What's left to look at?**

Two causes remain. When you sent a real `previous_message_id`, the Messages API returned `diagnostics: null`, and `usage.cache_read_input_tokens` is low or zero, your consecutive requests match but no cache entry was there to read. First, the entry may have expired between the two calls, so check how much time passed. Second, the prompt may be shorter than the minimum cacheable length, so check its size. Hunting for more differences in your system prompt, tools or message history won't help in this case, because cache diagnostics has already compared them and found no divergence.